**Q: I have a list of chunks and a matching list of embeddings. How do I load them into the vector store in the Claude Academy Vertex AI course?**

Create the store, then add each embedding together with its original text. This is step three of the RAG (retrieval-augmented generation) flow in "Claude with Google Cloud's Vertex AI", and it uses the course's custom `VectorIndex` class in Python:

```python
store = VectorIndex()

for embedding, chunk in zip(embeddings, chunks):
    store.add_vector(embedding, {"content": chunk})
```

`zip` pairs each embedding with the chunk it was generated from. The second argument to `add_vector` is a dictionary that holds the chunk's text under the `"content"` key. Keep that text in the store, because a later search needs to give you readable content and not only numerical vectors.